**When Claude Code starts asking again during auto mode**

If a Claude Code session in auto mode goes back to asking for your approval, the classifier may have hit its block limit. Auto mode pauses after three consecutive blocks or after twenty blocks overall. Any action that the classifier stopped can still go ahead if you want it to: approve it, and Claude may try it again. The place to find and approve those actions is `/permissions`, under the heading **Recently blocked**.